Tomás manages a bakery and has never kept a written task list. When Claude sets one up for him, he wants to know what the empty page will look like and whether it will arrive cluttered with sample entries to delete.

The task-management skill in the productivity plugin from anthropics/knowledge-work-plugins tells Claude to use this exact template, without example tasks, when creating a new `TASKS.md`:

```markdown
# Tasks

## Active

## Waiting On

## Someday

## Done
```

The file begins as a `# Tasks` heading followed by four empty sections. The skill's other instructions refer to these sections by name: new tasks go into Active, finished ones move to Done, and questions about what the user is waiting on are answered from Waiting On. Tomás gets a clean file with nothing to remove before he adds his first task.